**`ClaudeSDKClient.interrupt()` and the message buffer (Python Agent SDK)**

`ClaudeSDKClient.interrupt()` in the Python Agent SDK sends a stop signal, but it leaves the message buffer as it is. Messages the interrupted task had already produced stay in the stream, and that includes the task's `ResultMessage`. They must be drained with `receive_response()` before the program reads the response to any new query.

```python
# Inside an async with ClaudeSDKClient() as client: block
await client.interrupt()
async for message in client.receive_response():
    print(message)  # leftover messages, including the ResultMessage
```